The Activity Feed logs each trip of the Inference hooks circuit breaker as a single `inference_hooks_circuit_breaker_tripped` activity, one for every trip. The breaker is what stops enforcement after sustained webhook failures at the AI security server. For as long as it stays tripped, per-request Inference hooks activities are not written, which leaves the trip activity as the only trace of that window in the feed. The feature is restricted to Claude Enterprise organizations.